**I passed credentials on one Send call, the turn stopped early, and I resumed it. Do those credentials now stick to the thread for good?**

They don't. On a message thread in the Anthropic Go SDK (beta, with the conversation stored server-side), a resume reuses the params of the call that stopped, credentials included, but for that request only.

You need to pass per-call values again in these situations:

- after any failed call,
- after a broken stream,
- when you pass a token,
- when you disable resumption.

Note that a resume never reuses `FallbackCreditToken` or request options. If you use a tool runner or might resume by hand, set credentials on the thread when you create it instead of per call.